Planning a month of batches for a craft brewery takes Claude Opus 5.6 (`claude-opus-5-6`) many tool calls. The developer intends to recover from a mid-run failure by asking the helper object for the conversation so far, or else by looping over it a second time.

Neither works with the streaming tool runner in the Claude API's Python SDK (`client.beta.messages.tool_runner(...)` with `stream=True`), the beta-namespace helper that runs tools between turns. The Python runner exposes no `params` read for retrieving the history, and a consumed runner cannot be iterated again.

The planner has to keep its own list while it iterates. For each yielded stream, it appends the assistant turn from `stream.get_final_message()` and checks `stop_reason`. Only when that value is `tool_use` or `pause_turn` does it also append the result of `runner.generate_tool_call_response()`, skipping `None`. After a `ValueError`, a new runner starts from that list.